`x-api-key` and `anthropic-version` are both required when calling Claude Enterprise's Spend Limits API with cURL. The first holds the Enterprise Admin API key, and the second is the API version header. The Anthropic SDK and the `ant` CLI take care of `anthropic-version` themselves, so code that uses them does not set it. In Anthropic's SDK and CLI examples for this API, the Admin API key is read from the `ANTHROPIC_API_KEY` environment variable.